# Common Zoom OAuth scopes compared

A scope is a named permission that a Zoom OAuth app requests. The authentication-flows guide in the partner-built Zoom plugin's rest-api skill, part of Anthropic's knowledge-work-plugins GitHub repository, lists eleven common ones. The table groups them by the kind of data they cover.

| Area | Scope | What it allows |
|---|---|---|
| Users | `user:read` | Read user profile |
| Users | `user:read:admin` | Read all users (admin) |
| Users | `user:write:admin` | Manage all users (admin) |
| Meetings | `meeting:read` | Read meeting data |
| Meetings | `meeting:write` | Create/update meetings |
| Meetings | `meeting:write:admin` | Create/update any user's meetings |
| Recordings | `recording:read` | Access recordings |
| Recordings | `recording:write` | Manage recordings |
| Webinars | `webinar:read` | Read webinar data |
| Webinars | `webinar:write` | Manage webinars |
| Reports | `report:read:admin` | View reports |

Two pairs show what the `:admin` suffix changes in this list. While `user:read` reads a user profile, `user:read:admin` reads all users. Likewise `meeting:write` creates and updates meetings, and `meeting:write:admin` extends that to any user's meetings. Recordings and webinars each appear with one read scope and one write scope, and reports appear with the single scope `report:read:admin`.

The guide's best practice for choosing among them is to request only the scopes the app needs. It gives two reasons: a shorter list means less friction for users, and it means faster app approval. Applied to an app that only displays webinar data, that advice points to `webinar:read` without `webinar:write`.